**Where did `trust_grants` go? I dropped the user-profiles beta header from my Claude API calls and now I see something called `programs`.**

That switch is expected. On a `BetaUserProfile`, the record of an entity your platform serves through the Claude API, `programs` is present when the request sends no user-profiles beta header. It is absent under `user-profiles-2026-09-04` and earlier beta headers, which serve `trust_grants` instead.

The `programs` object gives the profile's standing in each Anthropic program. Its `cyber` key covers the Cyber Verification Program, and its `efs` key covers Enterprise Frontier Safeguards. Either key can be `null`. Code written against `trust_grants` has to read `programs` once it stops sending one of those older headers.